# Worked example: one task through a Python Agent SDK tracker

Follow a single todo through a tracker written with `claude_agent_sdk`. The session uses Claude Haiku 4.5, a model that has the Task tools by default in Claude Code v2.1.268 and later. The tracker's `self.tasks` dict is keyed by task ID, and the values below are illustrative.

**Creation.** A `TaskCreate` call arrives with `subject` set to "Write login form" and `active_form` set to "Writing login form". The tracker picks up this label for active work under either spelling:

```python
active = block.input.get("activeForm") or block.input.get("active_form")
```

**Result.** The next relevant message is a `UserMessage` with the tool result. Its `message.tool_use_result` is a plain dict shaped `{"task": {"id": ..., "subject": ..., "description": ...}}`. Suppose `task["id"]` is `"1"`. The task is stored under that key as `pending`, and the summary reads `0/1 completed` with 0 tasks in progress. The line shows the subject, "Write login form".

**Activation.** A `TaskUpdate` for `"1"` sets `status` to `in_progress`. The in-progress count becomes 1 and the line switches to "Writing login form". Had the update carried its own `activeForm` or `active_form`, that value would replace the stored one. With no label at all, the subject would remain.

**A stray update.** A `TaskUpdate` names ID `"7"`, which was never recorded. The tracker ignores it.

**Completion.** With `status` set to `completed`, the summary reads `1/1 completed`, and the line shows the subject again.

**Removal.** A final `TaskUpdate` has `status` equal to `"deleted"`, which is handled as removal followed by a redraw:

```python
if block.input.get("status") == "deleted":
    self.tasks.pop(task_id, None)
    self.display_progress()
    return
```

The dict is now empty, and `display_progress()`, the method that renders the summary, prints "Progress: no open tasks".